A university IT helpdesk agent can reset printers but seems unaware of the room-booking tools, although both live on the same internal server. The developer finds that the server hands out its tool list in pages and that the setup script read only the first.

When a Model Context Protocol (MCP) server is wrapped as custom tools in Claude Managed Agents (beta), pagination has to be handled in two places. The script that declares tools on the agent must declare every page. The self-hosted worker, the process in your sandbox that runs those tools, must list the same pages.

Fixing only the declaration leaves a gap. A worker answers just the tools registered with it, and a declared tool that no worker or client serves pauses the session with a `requires_action` stop reason until something posts the result.